**People using my Zoom Video SDK app drag the browser window around constantly. Can the video quality follow the space available?**

It can. The Zoom plugin's HD video resolution guide listens for `resize`, measures the container with `getBoundingClientRect()`, and attaches the video again at a quality that fits:

```javascript
window.addEventListener('resize', () => {
  const container = document.getElementById('zoom-container');
  const rect = container.getBoundingClientRect();
  
  // Adjust quality based on available space
  if (rect.width >= 1920 && rect.height >= 1080) {
    stream.attachVideo(userId, VideoQuality.Video_1080P);
  } else if (rect.width >= 1280 && rect.height >= 720) {
    stream.attachVideo(userId, VideoQuality.Video_720P);
  } else {
    stream.attachVideo(userId, VideoQuality.Video_360P);
  }
});
```

A container of at least 1920×1080 gets 1080p, one of at least 1280×720 gets 720p, and anything smaller gets 360p. Width and height must both reach the threshold.